`serverCommand` is the entry type that a stdio (local) MCP server must match when `allowedMcpServers` is set in Claude Code. The entry is one array holding the command and its arguments, and the match is exact, every argument in order.

```json
{ "serverCommand": ["python", "/usr/local/bin/approved-server.py"] }
```

A `serverName` match counts for a stdio server only if the allowlist has no `serverCommand` entries. The server's `env` block isn't part of the comparison, and servers that skip the allowlist check are exempt.